"Everyone keeps saying 'agentic,' and I can't tell how it differs from the chatbot I already use," a school administrator tells a colleague while preparing remarks for a staff meeting. He wants a plain distinction he can repeat.

One is available in Anthropic's on-demand webinar "The Future of AI at Work: Introducing Cowork." There, Anthropic frames agentic AI as the difference between asking questions and getting work done. It describes the future of AI at work as one "where Claude doesn't just answer questions, but actually does the work alongside you." For his remarks, the administrator can present this as Anthropic's view: the line falls between an assistant that replies and one that carries out work together with the user. The webinar sets out to show what "agentic AI" means in practice.